**Organizing a skill's main file**

Three headings organize the body of a Claude skill's main file in Anthropic's recommended layout: `## Instructions`, `## Examples` and `## Troubleshooting`. Above them sit a top-level heading with the name of the skill and, at the very top, YAML frontmatter giving the `name` and `description` fields. The layout is intended to be adapted to each skill, with bracketed placeholders swapped for specific content. It is the SKILL.md template found in "The Complete Guide to Building Skills for Claude".